**Should I verify the token signature myself?**

Over a weekend, Ingrid drafted a function that splits a JWT, decodes its parts and checks the signature by hand. She wants it to guard automatic sign-ins to her legal-research connector.

Those sign-ins use Enterprise Managed Auth, which lets organizations on Claude Team and Enterprise plans connect users to an MCP server without an OAuth consent screen. Claude presents a signed JWT, the identity assertion, and her authorization server validates it and returns an access token. For this validation, Anthropic warns developers to use the JWT validation built into their authorization server product, or that vendor's library, instead of writing their own signature verification.

Ingrid drops her function and uses the vendor's library. She still covers what a library may skip, such as confirming that the `typ` header is `oauth-id-jag+jwt`.